**Where a mid-conversation system message may stand in the Claude Messages API**

A mid-conversation system message is an operator instruction delivered partway through a conversation. In the Messages API, on supported models such as Claude Opus 5.6, you send one by appending an entry with `role` `"system"` to the `messages` array at the point where the instruction should begin to apply.

```json
"messages": [
  {"role": "user", "content": "Draft a release note."},
  {"role": "assistant", "content": "Here is a first draft."},
  {"role": "user", "content": "Add the bug fixes."},
  {"role": "system", "content": "From now on, write in British English."}
]
```

The placement rules concern messages that carry content, meaning `text`, `tool_addition`, or `tool_removal` blocks. Such a message cannot open the array. Anything that should hold from the very start goes in the top-level `system` field.

Three further conditions must all be true, or the request returns a 400 error:

1. The entry before it is a `user` turn, including one with `tool_result` blocks, or an `assistant` turn that ends in a server tool result.
2. The entry after it is an `assistant` turn, or nothing follows it.
3. It does not separate a `tool_use` block from its `tool_result`.

The example passes each test: a user turn comes before the system message, the array ends after it, and no tool call is pending.

Several `system` messages in a row are evaluated as one group. When any member carries content, the rules apply to the whole run, so what matters is the turn before the run and the turn after it.